**Timeline: how Zoom bot joins change around February 23, 2026**

The dates below come from the bot-authentication reference in the Zoom plugin for Claude (anthropics/knowledge-work-plugins). Two user tokens are involved: the ZAK (Zoom Access Key), which authenticates a bot as a Zoom user, and the OBF (On-Behalf-Of) token, which ties a bot to a user present in the meeting.

**Before February 23, 2026.** A Meeting SDK bot could enter an external meeting without either token; ZAK and OBF were optional. The join flow had three steps: generate the always-required JWT signature with role 0, get a ZAK token if the meeting was restricted to authenticated users, and call `ZoomMtg.join` with `zak` as an optional field.

**November 2025.** The reference dates Meeting SDK v6.6.10, with OBF-specific error codes, to this month. From that version on, a bot using an OBF token that tries to join before its authorizing user is in the meeting receives `MEETING_FAIL_AUTHORIZED_USER_NOT_INMEETING`.

**From February 23, 2026.** External meetings require either a ZAK or an OBF token. The reference's flow for this period has four steps: generate the JWT signature, get an OBF token for the meeting number, wait for the authorizing user to join using retry logic, and call `ZoomMtg.join` with `obfToken`. The token request looks like this:

```javascript
const obfToken = await getOBFToken(accessToken, meetingNumber);
```

**Lead time to plan for.** Development credentials for the Meeting SDK only work for the developer's own account, according to the reference. Joining external meetings takes production credentials, which involve a review of 4-6 weeks.